The Anthropic text watermark, which is present in text from supported Claude models, contributes zero additional tokens to the output. It also places no hidden characters in the text. A developer who receives a watermarked response through the Claude API therefore gets nothing appended or embedded in the form of extra tokens or concealed characters.